For a year, a bookstore chain has used a shelf-recommendation app that calls Claude on Amazon Bedrock, and it already has a user profile, the record that identifies an end customer to Anthropic. Now the chain wants its retained conversations in its own storage. Does the developer make a second profile?

No. When onboarding to Enterprise Frontier Safeguards (EFS) an end customer who has a profile and keeps it, the platform marks that profile as eligible instead of creating one.

The profile shouldn't change afterward. If the chain really needs a different one, its Bedrock project can't follow, because a linked project can't move to another profile. The platform repeats onboarding with a new profile and a new project, and doesn't change the profile more than once in any 30-day period.